**What does the script for comparing Claude API configs need to do, and what will running it cost me?**

Keep it small. One invocation takes the frozen set of test inputs, runs them through a single configuration, saves each output together with `response.usage`, and reports pass rate and cost per task. A sweep is just a loop that invokes it once per configuration.

These runs are real API spend, so estimate before starting:

```
inputs × configs × baseline cost per task
```

With 25 inputs and 4 configurations, one pass is 100 tasks priced at your baseline cost per task. Repeated trials add further runs. Get the go-ahead on the estimated total before running anything.